"Working with Claude Fable 5 in Claude Cowork" is an article Anthropic published on July 16, 2026, written by Josefina Albert of its Education team. It advises briefing Claude Fable 5 the way one would brief a colleague: say who the work is for, when it is needed and what it has to accomplish, instead of supplying a list of rules. Constraints like "keep it under two pages and use plain language" remain useful, the article says, but a constraint only tells Claude what not to do. Context explains what the work is for, so Claude can decide well in situations the constraints didn't anticipate.